**Defining a slash command as a skill in Claude Code**

To give users a command they run by typing `/skill-name`, a Claude Code plugin author writes a `SKILL.md` whose frontmatter names the skill, supplies a brief description for `/help`, hints at the arguments and lists the allowed tools:

```yaml
---
name: skill-name
description: Short description for /help
argument-hint: <arg1> [optional-arg]
allowed-tools: [Read, Glob, Grep]
---
```

This is the template for a user-invoked skill, as shown in the README of example-plugin in Anthropic's claude-plugins-official repository.